# Pull request description: send slow tool results later on supporting Claude models

**What changes.** Our Python agent has a video-rendering tool that takes a long time to finish. With async tools in the Claude API, the agent answers such a slow tool call right away and delivers the actual result later. This change enables that path per model.

**How support is detected.** The List Models endpoint of the Models API (the `models/list` method) returns `max_input_tokens`, `max_tokens` and a `capabilities` object for every available model. We read one entry as a dictionary:

```python
def can_try_async(model: dict) -> bool:
    return model["capabilities"]["async_tools"]["supported"]
```

**Why the gate is required.** A model whose `async_tools.supported` is `false` returns a 400 error for any request that contains either of these:

- the `wait_20261101` tool
- a `tool_result` block with `status: "running"`

For those models the request builder leaves out both and waits for the render to complete before replying.

**Why error handling stays.** The function is named `can_try_async` because `true` doesn't promise success. The API may still turn down the request, for example when the particular call can't be async, or when the organization has HIPAA readiness enabled.

**Rejected alternative.** An earlier draft checked `server_tools.supported`. That flag is unrelated to async tools. It becomes `true` when a model accepts at least one of two tools, web search and code execution, and it doesn't even speak for other server tools such as web fetch.